**Do we have to disable Claude Tag read-only mode before connecting another Slack workspace?**

Not for a new connection. While read-only mode is on, an organization owner may make a new connection to a Slack workspace or an Enterprise Grid.

Workspaces inside a Grid that is already connected follow two other rules. Adding such a workspace by hand is refused. Using Claude in a Grid workspace for the first time is allowed, and doing so sets the workspace up automatically. A workspace of a connected Grid can therefore join through first use, though nobody can add it manually. Read-only mode, which restricts manual changes in claude.ai and Slack, is part of the Claude Tag API, in beta for Claude Enterprise organizations only.